**The container that holds agent memories on Amazon Bedrock**

Agent memories in Managed Agents on Amazon Bedrock can be held in a container that has a name of its own. A developer might label one "User Preferences" and describe it as holding per-user preferences and project context, as Anthropic's sample response does. In the beta API this named container is called a `memory_store`, and it can be fetched with `GET /anthropic/v1/memory_stores/{memory_store_id}`.